**Q: I'm new to this. My little MCP Registry aggregator sees `1.2.3` and then `1.2.3-1` for the same server. The second one was published afterwards, so should I just go by date?**

Not for that pair. Both strings are valid semantic versions, and in that case an MCP Registry aggregator SHOULD order them with semantic versioning comparison rules. Under those rules a prerelease version such as `1.2.3-1` sorts before the regular version `1.2.3`, whichever was published first. The registry behaves the same way: a prerelease published after its regular version isn't marked "latest". Published timestamps are the comparison for two versions that are both non-semantic. If either version is marked "latest", the rule listed first says to treat it as later. The MCP Registry is in preview.